**`product: "claude_tag"` in the Usage and Cost Analytics API**

`claude_tag`, spelled with an underscore, is the `product` value that the beta Usage and Cost Analytics API returns for Claude Tag usage. The legacy Claude Enterprise usage and cost reports label that usage `claude-tag`, with a hyphen. On the request side, the new API's `products[]` filter accepts either spelling.

```
products[]=claude_tag
products[]=claude-tag
```